**SEP-2549 on the missing freshness signal**

SEP-2549, a Model Context Protocol (MCP) proposal created 2026-04-09, points out that notifications alone carry no freshness signal. Even a client able to receive them cannot tell how stable a list is. A server whose tool list changes once a day and a server whose list changes every second look identical, because each simply sends a notification when a change occurs. The proposal's time-to-live (TTL) fills the gap by giving the client an explicit freshness hint.